`folder-artifacts` is a skill in the Folder plugin from the Claude Marketplace. It deals with pages that Claude wrote and publishes them to Folder as artifacts, Folder's term for a page published this way. The skill also covers sharing the artifact, reading the notes people leave on it, and changing it with a new version. It is meant for when the person asks to publish, keep or share a page Claude made.